**Where the explanation of an example goes in a Claude prompt**

To tell Claude why a sample response is good, write the reasons as plain text beneath the response, outside the tags that enclose it. Here a sample meal plan is followed by praise for its structure, detail and fit with the athlete's needs:

```xml
<ideal_output>
[Your example output here]
</ideal_output>

This example is well-structured, provides detailed information 
on food choices and quantities, and aligns with the athlete's 
goals and restrictions.
```

The enclosing pair is `<ideal_output>` and `</ideal_output>`, and the added context comes after the closing one.